On her first day, a new hire clones an aquarium care app, launches it in the iPhone Simulator and gets no reply from Claude, although her colleague's phone answers fine.

The project uses App Attest, the mode in which a device proves the app is genuine and receives an access token. In Claude for Foundation Models (a beta Swift package for the OS 27 betas), App Attest can't run in the Simulator or on hardware without a Secure Enclave. She needs a different `auth:` value for each environment:

```swift
// Real device
ClaudeLanguageModel(name: .sonnet5, auth: .appAttest(clientID: "clid_..."))

// Simulator, development only
ClaudeLanguageModel(name: .sonnet5, auth: .apiKey("YOUR_API_KEY"))
```

The key is a Developer API key scoped to one workspace, from the Claude Console. It must stay out of release builds, because anyone can extract a key from a shipped app and make requests billed to the account.